Two background workers in a travel itinerary service sometimes update the same Claude API resource at nearly the same moment, and one of them gets a 409. The developer wonders whether the request is malformed, since it succeeds on other runs.

A 409 carries the error type `conflict_error`, meaning that the request conflicts with the current state of a resource. One example is a resource that was modified concurrently, which matches the two workers. Another is a value that must be unique but is already in use.

The fix has an order: resolve the conflict, then retry the request. With concurrent updates, the losing worker takes the other change into account before sending again. With a duplicate, it picks a value that isn't taken. The SDK includes 409 among the statuses it retries by default, unless an `x-should-retry` header says otherwise, so a 409 reaching application code needs that resolution step.